**`remoteFileDownloads`**

`remoteFileDownloads` is the setting in Claude Desktop on third-party (3P) that limits file downloads for SSH remote sessions. In these sessions, the Claude Code engine runs on a host that the user reaches over SSH, and every file read and edit happens on that host, in the working directory that the user chose. The session's interface stays on the user's device. SSH remote sessions require Claude Desktop 1.40609.0 or later.